A construction estimating tool keeps a long written procedure, a few calculation scripts, and some reference tables for producing bids. The developer pastes all of it into prompts and wishes Claude could pick up the bundle when a bidding task comes along.

Agent Skills match that wish. A Skill is an organized folder of instructions, scripts, and resources that Claude loads dynamically to perform a specialized task, so the procedure, scripts, and tables map onto its three kinds of content. Anthropic launched Agent Skills on October 16, 2025 as the `skills-2025-10-02` beta on Claude Platform.

One dependency is easy to miss: Skills require the code execution tool to be enabled. That tool provides sandboxed code execution, and it has needed no beta header of its own since February 17, 2026. The estimating tool must turn it on alongside the Skill.